**My agent keeps falling back and resending everything. Could I move the message thread onto the fallback model and be done?**

You can. Read the `model` value from the `fallback_message` entry in `usage.iterations`, then send a new create request with the full conversation, `model` set to that value, and no `fallbacks` field. Keep the `server-side-fallback-2026-07-01` beta header. The Claude API stores this thread immediately, and it remains on that model.

Don't copy your other parameters over unchecked. The fallback attempt may have run with settings different from the ones you sent, so a successful fallback doesn't prove that the model accepts your original values, and the API might reject them. Choose parameters valid for the fallback model. Message threads are a beta feature.